One thinking value succeeds on the Claude Messages API and fails with status 400 on the OpenAI SDK compatibility endpoint. A developer who tests a thinking setting with Claude Opus 5.5 on the Messages API and then reuses it through OpenAI SDK compatibility can meet exactly this rejection. The value in question is `"adaptive"`, the thinking `type` under which Claude determines whether and how much to think:

```json
"thinking": {"type": "adaptive"}
```

Accepted alternatives appear on the OpenAI SDK compatibility documentation page.